**How do I preview `ant apply` with no chance of changing anything?**

*I edited a few agent files and only want to read what would happen to our Claude API resources. I don't want to rely on answering "no" at a prompt.*

Add `--dry-run`. With that flag, the `ant` CLI's `ant apply` command (version 1.30.0 or later) prints the detailed plan and then exits, leaving everything as it was.

```bash
ant apply . --dry-run
```

The output is the same detailed view you get by answering `d` at the interactive approval prompt: the fields of every resource that would be created, and a field-by-field diff for every resource that would be updated.